From a terminal, a developer can check which files a Claude Managed Agents (beta) session has without writing SDK code. The listing is filtered by session ID, and that filter requires the Managed Agents beta header, so the header value goes on the command line as a flag. With `<session-id>` replaced by a real ID, the `ant` CLI command is:

```bash
ant beta:files list --scope-id <session-id> --beta managed-agents-2026-04-01
```

Running `ant beta:files list --scope-id` without the `--beta` flag leaves out a required header.